**We flip the thinking type per request in the same conversation. Could that be why prompt cache hits dropped?**

Yes, that would cause it. On the Claude API, changing the thinking type from one request to the next makes cached messages miss the prompt cache. The thinking type is the `type` value inside the `thinking` parameter, which configures the reasoning Claude does before answering. One example is going from `{"type": "adaptive"}` to `{"type": "disabled"}` on a model that accepts the latter.

To avoid this particular miss, keep `type` the same across the requests that are meant to reuse cached messages.